The key configured for a region and the key that the region is applying can differ during a key replacement for Claude on Google Cloud's Agent Platform. As long as the new key's status is `pending` or `failed`, the region applies the earlier key. In the Claude API's beta Google-managed data controls, the `ekey_...` ID of the External Key in use right now is reported as `effective_external_key_id` in the region's CMEK (customer-managed encryption key) status, with `null` standing for no applied key.